Consider an organization with an approved Anthropic program that begins calling Claude from two new Azure subscriptions. One needs the program and the other shouldn't have it. The organization links the first and leaves the second alone, because existing approvals can apply once a link is in place. The same reasoning holds for a new AWS account or Google Cloud project. The first subscription becomes a linked cloud account, Anthropic's name for a cloud account that you've proved you administer.